Someone reading the binder-gauntlet step catalogue (`steps.md` in anthropics/life-sciences) should not copy its commands as working flags, since none of them is a real flag of any tool. The generic wording is deliberate. How each tool is actually called on a given machine, or inside a given image, is something the user writes down in a separate file. Its template is `TOOLS.md.example`, and the filled-in version in the working folder is `TOOLS.md`.

```bash
cp ~/life-sciences/binder-gauntlet/TOOLS.md.example TOOLS.md
```